**We generate our environment config from a list of webhook addresses, and our services are in C# and PHP. What format does the host list want, and what is the field called there?**

Reduce each address to its hostname first. In a Claude Managed Agents cloud environment (beta) with `limited` networking, every entry in `allowed_hosts`, the list of hosts that the sandbox can reach, is either a bare hostname or a wildcard pattern such as `*.example.com`. Leave off the URL scheme, the port and the path. An address like `https://hooks.example.com/events` becomes `hooks.example.com`.

The field's spelling depends on the SDK. Your C# code uses `AllowedHosts`, the same name that the Go SDK uses. Your PHP code uses `allowedHosts`, which is also the Java SDK's spelling.